**A sevenfold gap between the winner and the tier above the grid**

For each dollar that the winning configuration spent, another option spent roughly seven. That ratio, about 7×, came from one measured Claude migration in which a team searched model tiers and effort levels for the cheapest setup of acceptable quality. The expensive option was the frontier tier, the model one step above the grid's default top row. Because the figure describes only that migration, another application should run its own eval before assuming a similar gap.